**Contents of a scheduled task's `SKILL.md` (Claude Code Desktop)**

The `SKILL.md` file of a local scheduled task in Claude Code Desktop has two parts. YAML frontmatter at the top holds `name` and `description`, and the body is the prompt:

```markdown
---
name: dependency-audit
description: Check dependencies for updates
---
Check this project's dependencies and list the available updates.
```

Three things are absent from the file: the schedule, the folder, and the enabled state. Change those through the task's **Edit** form or by asking Claude.